# Worked example: a Claude Code hook that refuses `rm`

This Bash script is meant to run as a `PreToolUse` command hook on the Bash tool in Claude Code. Such a hook runs before each matching tool call and receives JSON about the call on stdin.

```bash
#!/bin/bash
input=$(cat)

command=$(jq -er '.tool_input.command // ""' <<<"$input") || { echo "Blocked: can't read hook input" >&2; exit 2; }

if [[ "$command" == rm* ]]; then
  echo "Blocked: rm commands are not allowed" >&2
  exit 2
fi

exit 0
```

Three kinds of input show how it behaves.

1. **A command starting with `rm`.** The pattern matches, the message goes to stderr, and exit code 2 stops the tool call. Claude gets the stderr text back as the tool's error:

   ```text
   PreToolUse:Bash hook error: [${CLAUDE_PROJECT_DIR}/.claude/hooks/no-rm.sh]: Blocked: rm commands are not allowed
   ```

2. **Input that `jq` can't read.** The `||` branch runs, so the call is blocked as well.
3. **Any other command, or input with no command.** A missing command becomes an empty string. The script reaches `exit 0`, makes no decision, and the normal permission flow applies.

The exit code is 2 on purpose. Had the script used `exit 1` with no valid JSON output, Claude Code would treat the run as a non-blocking error and the call would proceed, unless the hook were one whose failure blocks the action. The same code rejects a prompt when a `UserPromptSubmit` hook returns it. Because this script prints no JSON, stderr supplies the message; JSON making a blocking decision would supply its own reason in place of stderr.